To bill a customer through Claude Platform OAuth (beta), your back end authenticates as an account that doesn't represent a person. The account belongs to your own Claude organization, your company's account with Anthropic. Non-human accounts of this kind are service accounts, and the one used for billing a customer is known as your app's operator service account.